A developer at an online furniture store has to sort every incoming customer email into "returns," "delivery," "billing" or "other." Thousands arrive each hour, each needs a label quickly, and sending them all to a large model costs more than the task is worth.

Claude Haiku 5.5 fits this job. It is the current Haiku model on Claude Platform, built as the fast, low-cost option for high-volume, latency-sensitive work. Classification, routing, extraction and sub-agent tasks are its typical uses, and email triage is both classification and routing.

Claude Haiku 5.5 is the successor to Claude Haiku 4.5. It has a 1M context window and a maximum output of 128K tokens, so even a very long email thread fits in one request along with the labeling instructions.